When a user asks Claude to schedule someone in Zeeg, find a slot, or move or cancel a booking, the Zeeg plugin has a skill for the request. That skill can also hand over a meeting or mark a no-show, and it finds open times, all through the Zeeg MCP tools. Its name is `booking-operations`.